A technical writer named Hana built a Claude Code mod to show which documents changed most recently. Files inside subfolders never appear in its report, and the folders themselves sink to the bottom as if they had no date.

Both symptoms follow from how `$.fs.list(path)` works in the mods API, the `$` object that a mod's hooks receive. The call isn't recursive. It returns the entries of one directory, each shaped as `{ name, kind, size, isLink, mtimeMs }`. For a file, `mtimeMs` holds the modification time in milliseconds since the epoch. For any other kind of entry it is `0`.

```javascript
const entries = await $.fs.list('docs')
const newest = entries
  .filter((x) => x.mtimeMs > 0)
  .sort((a, b) => b.mtimeMs - a.mtimeMs)
```

To include nested documents, Hana's mod calls `$.fs.list` again for each subfolder.